The MCP connector, which links Claude Managed Agents (beta) to Model Context Protocol (MCP) servers, can be turned off for an organization by an admin in the Claude Console, a setting unavailable on Amazon Bedrock. With it off, three operations fail: creating a session whose agent has MCP servers, updating a session to add an MCP server, and validating an MCP OAuth credential in a vault (a collection of registered credentials).